# Pairing session: giving a self-hosted agent a stock lookup

*Two engineers build a Python SDK worker for a Claude Managed Agents (beta) `self_hosted` environment.*

**Ines:** I need bash plus one internal tool. Do I write the polling loop?

**Tom:** No. Python, TypeScript and Go each offer three helpers, and `EnvironmentWorker` covers polling, setup and tool runs. You'd choose `work.poller()` to receive each claimed session and decide what happens, such as launching a sandbox. `client.beta.sessions.events.tool_runner()` is for work you already claimed: it takes a session ID and a tool list and runs the calls.

**Ines:** Where does my tool go?

**Tom:** In the `tools` factory, which receives the session's `AgentToolContext`. List everything the agent can call, because the worker answers no other tool. Without a factory you get the standard agent toolset.

```python
import asyncio, contextlib, os, signal
from anthropic import AsyncAnthropic, beta_async_tool
from anthropic.lib.environments import EnvironmentWorker
from anthropic.lib.tools.agent_toolset import beta_bash_tool


@beta_async_tool
async def check_stock(sku: str) -> str:
    """Return the stock level for a SKU."""
    return f"{sku}: 12 units"


async def main() -> None:
    key = os.environ["ANTHROPIC_ENVIRONMENT_KEY"]
    async with AsyncAnthropic(auth_token=key) as client:
        worker = EnvironmentWorker(
            client,
            environment_id=os.environ["ANTHROPIC_ENVIRONMENT_ID"],
            environment_key=key,
            tools=lambda env: [beta_bash_tool(env), check_stock],
            max_concurrent_calls=4,
        )
        task = asyncio.create_task(worker.run())
        loop = asyncio.get_running_loop()
        for signum in (signal.SIGINT, signal.SIGTERM):
            loop.add_signal_handler(signum, task.cancel)
        with contextlib.suppress(asyncio.CancelledError):
            await task


asyncio.run(main())
```

**Ines:** What does the 4 change?

**Tom:** By default a session runs one tool call at a time. At 4, calls from different session threads can overlap, so `check_stock` must be safe to call concurrently. `None` removes the cap.

**Ines:** And inside one thread?

**Tom:** Those stay sequential, except in a session with async tools. There, only calls to the same built-in tool wait for each other, and `write` and `edit` count as one tool.